Both variants of Claude Models on Google Cloud, the Anthropic managed one and the Google managed one, share a Claude Fable 5.2 option with the Claude API and with Claude in Microsoft Foundry (for Foundry deployments hosted on Anthropic). The option applies to Messages API requests, and Claude Mythos 5.2 offers it in Messages API requests too, on that model's own list of platforms. Its name is fast mode.